Claude Code is Anthropic's agentic coding tool, meaning that it takes actions itself: it can directly edit files, run commands and create commits. Developers are the audience it was designed for. Its use is not restricted to them, however, because Claude Code can be applied to all kinds of file manipulation on a desktop.